**Containers that never touch the network**

Mei builds the container images for her company's build farm. The containers run with no route to any git host, yet they need the team's plugins. Her first idea is to set `CLAUDE_CODE_PLUGIN_KEEP_MARKETPLACE_ON_FAILURE=1` in the image.

That variable doesn't suit a fully offline Claude Code deployment. It makes Claude Code skip re-cloning a marketplace, the catalog plugins are installed from, only when a checkout containing `.claude-plugin/marketplace.json` already exists. A marketplace that was never cloned still gets a clone attempt, and in an environment that can't reach the host, that attempt fails.

The setting meant for Mei's case is `CLAUDE_CODE_PLUGIN_SEED_DIR`. With it, she pre-populates the plugins directory at image build time, the approach Claude Code offers for seeding containers and CI.